**Three tool results, three copies of the notice**

A Claude agent's turn returns three tool results just before the application's call limit is reached. If the application writes its warning inside existing messages, the text belongs at the end of all three results, not just one. The alternative is to send the warning as a separate new message. These are the two placements for the last-call message, and they mirror those of the elapsed-time clock. Some models may take text in or right after a tool result for a prompt injection, so verify the target model first.